**Q: We moved our OpenTelemetry collector and left a redirect at the old URL, like we do for every service. The Claude API stopped sending spans right away. Why?**

The Claude API never follows redirects when it delivers to a telemetry destination. One 3xx answer from the endpoint disables the destination at once, without the waiting period that applies to sustained delivery failures. The destination's `state` then reads:

```json
{"type": "disabled", "reason": {"type": "redirect"}}
```

For this beta organization feature, the registered `endpoint_url` (or `traces.endpoint_url`, if you set one) has to be an address that answers deliveries directly. Spans produced while the destination is disabled aren't delivered later, so the traces from that period won't arrive once you fix the URL.